The Data Note in the `/pre-meeting` template of Anthropic's Claude for Financial Advisors plugin has a Reference line naming what the household's figures are compared against. It takes one of four forms: an investment policy statement (IPS) with its date, an assigned model with its name and as-of date, a stated tolerance captured by the meeting-intelligence tool, or "no stated reference on file". Every figure that carries a reference must name it in exactly that form, and figures in the Executive Summary are included.

```
- **Reference:** [IPS dated [date] | assigned model [name], as of [date] | stated tolerance captured by [the meeting-intelligence tool] | no stated reference on file]
```